A systems engineer manages Claude Desktop for two teams. One team reaches Microsoft 365 through the local connector and the other through the remote connector. He added the labels to block for the first team and assumes the second is covered too.

It isn't. The `sensitivityLabels` list, which names the Microsoft Purview sensitivity labels to block, belongs to a local Microsoft 365 connector entry in `managedMcpServers`, and a list covers only its own entry. It doesn't apply to the remote Microsoft 365 connector.

The remote connector takes its labels from elsewhere: if a Claude Enterprise organization has connected the tenant, a remote connector entry follows the labels that organization blocks. For the second team, he should check whether such an organization has connected the tenant and which labels it blocks. The Claude support article "Block files and email from Claude by sensitivity label" covers that setting.